Launch day for a language-exchange app is close, and some chats on Claude Fable 5.2 die with a 400 error because a formatting step alters old messages. The repair will take a few days, and the developer needs chats to keep going meanwhile.

Those errors come from the prefix check, which rejects `thinking` blocks whose preceding `system` prompt, `tools` or messages changed. The `prefix_mismatch_behavior` setting decides what happens on a mismatch. Its default is `"error"`. Setting it to `"drop_block"`, with the `thinking-binding-controls-2026-08-01` beta header, drops the affected blocks and continues without that reasoning. Treat it as a stopgap and not a long-term setting, because dropping blocks can raise output tokens. Once the formatting step stops editing history, and a mismatch can only mean a bug in the code, production should run with `"error"`.